The closing of standalone Claude Design led to two changes in Claude Code on December 16, 2026. First, version 2.1.349 dropped the commands `/design-login`, `/design consent` and `/design revoke`. Second, Design System artifacts became the only destination for publishing through the command that stayed, which was `/design-sync`.